A message in a public Slack channel can turn up in Claude's keyword search even when nobody ever added Claude to that channel. Admins have no switch that disables this search entirely, and the available control is an Owner restricting it to channels that Claude is in. This behavior belongs to Claude Tag, the Claude app for Slack, in any workspace connected to the Claude organization.